`cma-server-values.yaml` configures the `cma-server` Helm chart for self-hosted Claude Managed Agents on Kubernetes. It marks the install as new with `earlierNames: false`, names your image registry, gives the database connection string, and lists environments. Drop `require_auth` from the string if your database doesn't store passwords as SCRAM. The top-level `release` line carries the image tag version.

```yaml
earlierNames: false
release: 1.2.3
image:
  registry: us-docker.pkg.dev/my-project/cma
database:
  url: host=10.20.0.5 port=5432 user=cma_server dbname=cma_server sslmode=require require_auth=scram-sha-256
environments:
  - name: default
    namespace: cma
```